A legacy modernization needs one document that a steering committee can approve and that engineering can then carry out. In the code-modernization plugin (anthropics/claude-plugins-official), that document is the Modernization Brief, a phased plan saved as `MODERNIZATION_BRIEF.md` in `analysis/$system/`. It draws on all the analysis already in that folder. The target stack comes from the optional second argument; without it, the stack in `INTENT.md` applies, and if that gives none, a stack is recommended from the assessment. The command that writes the plan is `modernize-brief`, and its argument hint is `<system> [target-stack]`.